The Code Review check run was improved in Claude Code 2.1.280 to report on REVIEW.md, a file of instructions for a review. When REVIEW.md instructions were cut, or left out of a review, for exceeding a size limit, the check run now says so. Its message names both the file and the limit.